Counting each record exactly once matters when commit totals for hundreds of developers are summed across many pages. The Claude Code Analytics API protects against both gaps and repeats: a consistent data boundary holds for the duration of each pagination session, and incoming data does not destabilize the paging. The mechanism behind this is cursor-based pagination, offered for organizations with large user counts. Its cursor, delivered in the `next_page` field of a response, encodes where the last record sat so that the next request resumes from that position.